A page served without the `Cross-Origin-Opener-Policy` and `Cross-Origin-Embedder-Policy` headers (COOP/COEP) is handled in the Zoom plugin's Client View example, from Anthropic's knowledge-work-plugins repository, by one computed option. The expression `!window.crossOriginIsolated` is true on such a page, and it is assigned to `disableCORP`. That option goes alongside `leaveUrl` and the `success` and `error` callbacks in the object passed to `ZoomMtg.init()` of the Zoom Meeting SDK for Web.

```javascript
ZoomMtg.init({
  leaveUrl: '/meeting-ended',
  disableCORP: !window.crossOriginIsolated,
  success: () => {},
  error: (err) => console.error('Init error:', err)
});
```